**Q: Cloud recording indicator, Zoom Video SDK for Web. Which event, and which states?**

Use `recording-change`, which fires when the cloud recording state changes. Its payload has a single `state` field of type `RecordingStatus`:

```typescript
client.on('recording-change', (payload: {
  state: RecordingStatus;
}) => {});
```

The events reference in the Zoom plugin, a partner-built Claude plugin in anthropics/knowledge-work-plugins, lists three statuses. `Recording` means that recording is in progress, `Paused` means that it is paused, and `Stopped` means that it has stopped. An indicator therefore has three cases to handle, since a paused recording is reported separately from a stopped one. Individual recording consent comes through another event, `individual-recording-change`.